**Q: We maintain one Python service and one Go service, and both will use Claude's MCP connector. How does each opt in to the beta?**

The MCP connector, which lets Claude call tools on a remote MCP server from the Messages API, requires the beta flag `mcp-client-2025-11-20` and the beta namespace. In Python, call `client.beta.messages.create(...)` and pass the flag in `betas`:

```python
client.beta.messages.create(
    model="claude-opus-5-6", max_tokens=1024,
    betas=["mcp-client-2025-11-20"],
    mcp_servers=[{"type": "url", "url": "https://example/sse", "name": "example-mcp"}],
    tools=[{"type": "mcp_toolset", "mcp_server_name": "example-mcp"}],
    messages=[...],
)
```

The Go SDK expresses the same flag as a typed constant, `anthropic.AnthropicBetaMCPClient2025_11_20`. If the Go codebase still refers to the older constant ending in `2025_04_04`, replace it, since that constant is deprecated.